**Decision guide: how an always-on agent should reach its user**

Most AI agents stream their response as it is generated. Always-on agents do most of their work in the background, so the user gets the outcome and a few details. Anthropic's guide "Building always-on agents" addresses four decisions about that delivery.

**Does this run need to say anything?** A run, one period of agent work, ends in one of three ways. The agent sends a message to the outbox, decides that nothing needs to be sent, or uses a deferred tool call to request permission or additional input.

**Is a formal outbox needed?**
- Most always-on agents can get by with a "send" tool that delivers the message directly to the user.
- A formal outbox is needed only to pace the agent's messages or to let the agent recover from errors. It is a separate table of outgoing messages where finished work waits. A dispatcher, usually a background service, reads the pending messages, decides what to deliver, and sends it.
- A request from a deferred tool call can travel through the outbox or appear directly in the interface.

**How does the agent avoid repeating itself?** It tracks what it has already told the user. One option is a separate memory file loaded at the start of each run. The other is to have the worker, the service that starts runs, load the agent's last few messages with the user.

**How often should it write?** Too many messages make an agent noisy, and too few mean that it misses things the user needs to know. Anthropic recommends building evals to find the balance. Its practical advice is that the agent should start quiet and earn more of the user's attention over time.